**`File: "data.csv"` in `BetaFileUploadParams`: is passing the path right? Anthropic Go SDK, file meant for a Managed Agents session.**

Pass the opened file rather than its path. The `File` field of `anthropic.BetaFileUploadParams` accepts the handle that `os.Open` gives you, so the sequence is open, defer the close, upload. Two things can fail along the way, and each gets its own error check: one after `os.Open` and one after `client.Beta.Files.Upload`.

```go
csvFile, err := os.Open("data.csv")
if err != nil {
    panic(err)
}
defer csvFile.Close()

file, err := client.Beta.Files.Upload(ctx, anthropic.BetaFileUploadParams{
    File: csvFile,
})
if err != nil {
    panic(err)
}
fmt.Printf("File ID: %s\n", file.ID)
```

Hold on to `file.ID`. It is the value that a Claude Managed Agents session lists in its `Resources` when it mounts the file.